**Shrinking tool-result rows in two checks**

Fitting a row set into an MCP tool result takes two size checks in this TypeScript snippet. Failing the first triggers `rows.map((r) => pick(r, keep))`, where `keep` holds the columns the widget's rendering spec references. Failing the second triggers a slice, sized by dividing the 130,000 limit by the JSON length of row zero.

```ts
const MAX = 130_000;
let out = rows;
if (JSON.stringify(out).length > MAX) {
  const keep = referencedFields(spec); // field: + datum.X refs
  out = rows.map((r) => pick(r, keep));
  if (JSON.stringify(out).length > MAX) {
    const per = JSON.stringify(out[0] ?? {}).length || 1;
    out = out.slice(0, Math.floor(MAX / per));
  }
}
```

The snippet appears in `payload-budgeting.md` of the `build-mcp-app` skill, in the mcp-server-dev plugin of anthropics/claude-plugins-official.